Citations in the prep doc produced by the pre-meeting skill of Anthropic's Claude for Financial Advisors plugin always name the system they came from and keep their citation id and page. Claude is told to carry each one in the form that the read of that system gave it. Two edits are provided for: adding the system's name where the original form lacks it, and shortening the document's name. Nothing else in the citation may be shortened.